**Q: A contractor leaves Friday. In our Claude Console organization, which API keys act as her personally, and which belong to automation?**

Check each key's `principal` field in the Claude Admin API's key list. It names the identity that the key acts as, and it has three forms:

- `{"type": "user_actor", "user_id": "user_..."}`: a personal key. Compare the `user_id` with the contractor's ID to find hers.
- `{"type": "service_account_actor", "service_account_id": "svac_..."}`: a service account key. A service account is a non-human identity.
- `null`: a workspace key.

With the Python SDK:

```python
client = anthropic.Anthropic()

for api_key in client.organization.api_keys.list(limit=10):
    print(f"{api_key.id}: {api_key.name} {api_key.principal}")
```

Leaving out the `workspace_id` filter matters here, because any such filter omits keys scoped to the organization.